**Why a command sandboxed by `srt` on Linux cannot create user namespaces**

On Linux, Anthropic Sandbox Runtime (`srt`) implements each write deny as a read-only bind mount. Such a mount guards its path only within the mount namespace where it was created. Creating a user namespace requires no capability, and the creator receives a full capability set over a private copy of the mount tree. From that copy the protective binds can be removed. A sandboxed command is therefore, by default, forbidden to create one.

The seccomp isolation layer enforces the rule through a second system call filter, installed beside the one for Unix sockets. It answers `EPERM` to `unshare` and `clone` when they carry the user-namespace or mount-namespace flag, and to `setns`, `mount`, `umount2`, `pivot_root` and the newer mount calls. It answers `ENOSYS` to `clone3`, which sends libc and the language runtimes to `clone`. The layer also sets `user.max_user_namespaces` to zero inside the helper's own user namespace.

This filter matters most for a root caller, whose command keeps a full capability set in the helper's nested user namespace; there the filter, and no lack of capabilities, holds the filesystem policy. A non-root caller's command has no capabilities, and the README prefers a non-root caller where there is a choice.

The cost falls on programs that sandbox themselves with user namespaces: the namespace sandbox of Chromium and Electron, rootless podman and buildah, a nested bubblewrap or `srt`, and `unshare -r` in a build script all fail with `EPERM`. Setting `allowNestedUserNamespaces: true` lets them run, but `denyWrite` and the mandatory denies must then be treated as not holding against any command run under it.